**Where to check Claude API limits**

A developer who receives a 429 rate limit error from the Claude API may want to see what the organization's limits are and which usage tier they come from. Rate limits are set for the organization and depend on its tier, so both pieces of information are relevant. The place to view the organization's current tier and limits is the Claude Console.